`https://claude.ai/api/mcp/auth_callback` is the redirect URI that a connector developer registers in their authorization server when creating an OAuth client for Anthropic to hold. The client has to be a confidential one, with both a client ID and a secret made for Claude. Creating it and registering the URI come first, and entering it in the Claude developer portal comes after. These are the setup steps for the authentication type `oauth_anthropic_creds`, or Anthropic-held client credentials.